Model request identifiers in Claude for M365, Anthropic's add-ins for Office apps, accompany each request for a model response. There are three in every deployment: the name of the add-in, a random identifier for the device, and a session ID. For a chat message, the session ID is the ID of the conversation. A Claude account sign-in adds the user's account ID. In third-party platform deployments, which use the organization's own Vertex AI, Bedrock, Azure, or gateway endpoint, requests carry no account ID and no email address.